**My directory listing for Claude's memory tool recurses all the way down, prints sizes in bytes and includes dotfiles. What's the recommended output?**

Three things should change. Stop at 2 levels deep, print human-readable sizes such as `5.5K` or `1.2M`, and drop `node_modules` along with hidden items, meaning those whose names start with `.`. When the `view` command targets a directory, return a header and then one line per entry, with a tab character (`\t` below) between size and path:

```text
Here're the files and directories up to 2 levels deep in {path}, excluding hidden items and node_modules:
{size}\t{path}
{size}\t{path}/{filename1}
{size}\t{path}/{filename2}
```

This layout is the recommended one; Claude reads whatever text your `tool_result` holds, so you may deviate if your application needs to.